**Why does an AI governance setup interview open by asking what my company sells? And do I really have to type out a description?**

Part 1 of the cold-start interview in Anthropic's ai-governance-legal plugin, titled "Builder, deployer, or both?" and budgeted at 3-4 minutes, starts there because the playbooks of a SaaS vendor, a hardware distributor and a services firm are completely different. The skill calls this the single most important context, and the builder/deployer question only makes sense on top of it.

You can skip the typing. Paste a link to your company website, your "about" page, your Wikipedia article or your latest 10-K, and the interview extracts what it needs. One sentence also works: what you sell, to whom, and how (direct sales, channel, marketplace or subscription).